After an IT team adds a model to the `GET /v1/models` response of an `anthropic`-format LLM gateway, users can pick up the change without logging out, which would delete their saved Outlook conversations. Closing the Claude pane, selecting an email, and selecting the Claude button is enough, because every pane load makes Claude for Outlook fetch the list again. Should the menu stay missing although the model is listed, the next step is an Outlook restart or, in Outlook on the web, a page reload.